**Q: I'm proofreading my first initiation report. I assume the initiating-coverage skill's accuracy check goes beyond spelling and covers the math and charts too?**

A: It does cover both. The quality checklist for the initiating-coverage skill, in the equity-research plugin of the anthropics/financial-services repository, lists six accuracy checks. Two concern typos: none in the ticker symbol and none in the company name. All dates must be accurate, and all calculations must be verified. Charts must match their text descriptions. Lastly, all numbers must be properly formatted, with the checklist naming $ signs, % signs and commas.